**When no one answers a request to open a page**

A request from Claude to open a web page can go unanswered when nobody responds to it. Since Claude Code 2.1.340 there is a fallback for that situation, which is to run a search for the page in place of opening it. Anthropic's changelog describes the fallback as an improvement to cloud scheduled tasks.